**How far does a parent-level key reach?**

*I inherited a script that loops over a list of secrets, one per linked organization, because the author assumed Compliance Access Keys can't see across organizations. Can I simplify it?*

You can, provided you have a key that covers the parent organization. In the Compliance API, a Compliance Access Key covering the parent returns directory data from every linked organization underneath it, so that single key reaches the entire tree. Call `GET /v1/compliance/organizations` with it to get every organization the key covers, then use each record's `uuid` as the `{org_uuid}` path parameter on per-organization endpoints such as `/v1/compliance/organizations/{org_uuid}/users`. Scopes still apply: listing organizations needs `read:compliance_org_data`, and listing users needs `read:compliance_user_data`.